Each month a finance analyst at a biotech company asks how much Claude spending came from meetings, how much from scientific work, and how much from particular labeled conversations. The developer who feeds her spreadsheet from a Java job has been splitting the totals by hand.

The usage and cost reports in the Anthropic Java SDK gained what he needs over two releases. Version 3.22.0 (2026-12-14) added chat and session tags to the reports and added Claude Meetings to their product filter. It also added `allow_on_chats_and_sessions` to Project tag keys. Version 3.25.0 (2026-12-18) added Claude Science to the product filter.

With 3.25.0 or later, his job can filter the usage and cost reports to Claude Meetings or to Claude Science and use the chat and session tags for the remaining breakdown.